Someone who wants to locate an in-network doctor, check how real patients have rated that doctor, and book an appointment instantly can do all three from inside Claude. The Claude marketplace lists a plugin for this purpose, and its name is Zocdoc. On the marketplace page, an "Add to Claude" link sits beneath the plugin's name and short description.